**Q: I want our pipeline to manage organization resources, so I planned to write `oauth_scope = "org:admin"` on an `anthropic_federation_rule` in Terraform. Will that apply?**

No. Through the Claude API, a Workload Identity Federation rule's `oauth_scope` is limited to two values, `workspace:developer` and `workspace:inference`. A rule with any other scope, `org:admin` included, has to be created and managed in the Claude Console. For your pipeline, make the `org:admin` rule there and target a service account whose `organization_role` is `admin`, because the default `developer` role is insufficient. A federation profile that uses this rule can then manage organization resources with the Anthropic Terraform provider, within the federation permission limits.